The primary thread and the session threads are the two ways to observe a multiagent session in Claude Managed Agents (beta). The primary thread is the session-level event stream at `/v1/sessions/{session_id}/events/stream`, a condensed view of activity across every thread. It shows when subagents start and end their work, plus blocking events such as tool permission requests, but not their full activity. A session thread is where you examine what one particular agent did.